**Q: I've already built tool loops with the Messages API. Is computer use a different architecture that I need to learn?**

No. Computer use runs on the tool loop you already have, except that some of the tool results are screenshots. One pass looks like this:

1. Claude asks for a screenshot.
2. Your program takes one and sends it back as an image.
3. Claude looks at the image and sends the next action, such as a click at given coordinates or some text to type.
4. Your program carries out that action on the desktop.

The cycle repeats until the task is done. A short job such as exporting a PDF set might mix `screenshot`, `left_click` and `type` actions across seven steps.